The platform-analytics rules of Anthropic's Claude for Financial Advisors plugin (partials/rules/platform-analytics.md) open with this instruction: "Quote what the platform returns rather than recomputing it." A platform here is a third-party system connected to the plugin that computes portfolio analytics. Its figure is the one Claude is to use. If the platform returns a breakdown split into buckets, Claude is told to quote it row by row, just as it came back, and never to re-aggregate the rows into a total of its own.